An address such as `https://gateway.example.com` is a valid base URL for an OpenTelemetry collector in the Claude API. Addresses that break the rules include one on plain `http`, one with an IP address in place of a hostname, one on a port other than 443, one with a query string, fragment or embedded username and password, and one longer than 2,048 characters. These rules govern the OTLP/HTTP base URL that you send as `endpoint_url` when registering a telemetry destination with `POST /v1/organizations/telemetry_destinations`.

```json
{
  "endpoint_url": "https://gateway.example.com:443",
  "workspaces": { "type": "all" }
}
```